A DevOps engineer at a freight-quoting startup is preparing a laptop for a setup that will keep retained Claude traffic from shipping customers in the startup's own bucket. She wants everything installed before she begins, and she knows the company uses VPC Service Controls.

The setup is Enterprise Frontier Safeguards (EFS) for platforms on Claude models on Google Cloud (Google managed), currently in beta (Preview). It needs four tools: the gcloud CLI, the `ant` CLI, `jq`, and Terraform 1.9 or later. The gcloud CLI must be signed in:

```bash
gcloud auth login
```

Her company's network configuration adds an earlier step. A platform that uses domain-restricted sharing or VPC Service Controls should talk to its Anthropic account team first, so she contacts the team before linking projects or creating buckets.